Halfway through a conversation with Claude about budget planning, a finance associate realizes that he needs a revenue chart. He isn't sure whether he has to leave the chat to make one, or where the chart will end up afterward.

Claude Data has two starting points, once his data is connected. He can ask Claude in any chat, including the current one: "Build a dashboard of this quarter's revenue by region." He can also start from the Artifacts tab:

1. Go to the "Artifacts" tab.
2. Select "Data."
3. Describe what to make.

Either way, everything he creates is saved in the **Artifacts** tab, so that is where he looks for the dashboard later. Claude Data is available on Pro, Max, Ultra, Team, and Enterprise plans.